Two questions settle which thinking mode a Claude Messages API request should use. Does the model reject adaptive thinking? Is this existing code that sets a thinking budget and is still waiting for migration? If both answers are no, use adaptive thinking and adjust effort to manage how deep and how costly the reasoning is, including on a model that accepts both modes. A yes to either question is the case for the deprecated `budget_tokens` mode, called extended thinking.